**Q: When I return a tool result to Claude, can I send just the result message? Seems redundant to repeat the rest.**

Send the full history. The follow-up request to the Claude Messages API lists three messages: the original user message, Claude's previous response as an assistant message, and a user message holding the `tool_result` block. It also passes the same `tools` and `tool_choice`. In the Anthropic Python SDK, `response` below is the first reply, `tool_use` its tool-call block, `result` your tool's output and `user_request` the original text:

```python
followup = client.messages.create(
    model="claude-opus-5-6",
    max_tokens=1024,
    tools=tools,
    tool_choice={"type": "auto", "disable_parallel_tool_use": True},
    messages=[
        {"role": "user", "content": user_request},
        {"role": "assistant", "content": response.content},
        {"role": "user", "content": [{
            "type": "tool_result",
            "tool_use_id": tool_use.id,
            "content": json.dumps(result),
        }]},
    ],
)
```

`response.content` goes in directly as the assistant message's content.